# The anatomy of the Managed Agents session viewer

The Claude Console includes a session viewer for Claude Managed Agents, a beta feature. Access is limited to Developers and Admins. The entry point is the Sessions page at `platform.claude.com/sessions`, a workspace-wide list that gives each session's agent, creator, creation time, status, cost and token usage. Selecting a row opens the viewer, which has three parts.

The **timeline minimap** presents the session's activity over time as an overview that can be zoomed. A multiagent session gets a separate lane for each of its threads. A lane, when selected, brings up that thread, and a mark, when selected, jumps to the event that it stands for.

The **transcript** is the conversation itself, organized by model request. It includes thinking, tool calls together with their inputs and results, and message text while it streams. A reader can filter the events, and can copy or download them as JSON.

The **Inspector** is a side panel that can be resized. Its five tabs are Session, Events, Tools, Resources and Threads. The first of these, Session, holds the session's details and metadata and tracks its cumulative cost over time. If the session has a budget, meaning a spend limit, the tab also shows spend against it.

Sessions are stateful resources, and a transcript persists until you delete it. Managed Agents is not eligible for zero data retention (ZDR), with one exception: self-hosted Managed Agents under Legacy ZDR.